**Funding rates, open interest, orderbook depth and trade history for digital assets**

Funding rates, open interest, orderbook depth and trade history are four data types that one Claude marketplace listing promises by name. They sit within a wider offering of regulated indices, benchmarks, spot prices, futures data and options data, described in the listing as spanning leading exchanges. The product making this claim is the CoinDesk Data & Indices Connector, shown in the marketplace as "CoinDesk".